**Staying quiet until the analysis lands**

Crop-health analysis of satellite images takes several minutes in a farm advisory app. Its loop replies "not yet" the instant Claude asks to pause, which produces a request with no news in it.

With async tools on the Claude Messages API (supported models only, such as `claude-opus-5-6`), the app declares a wait tool, shown here in Python:

```python
{"type": "wait_20261101", "name": "wait", "max_wait_seconds": 600}
```

If `wait` is the only tool that Claude calls and a background call is running, the loop holds the wait call, meaning it leaves the call unanswered. The hold ends when a running call finishes or the time limit passes. The loop then answers the wait call and puts the late results, the final `tool_result` blocks of finished calls, in that same message. If Claude calls only `wait` while nothing is running, the loop skips the hold and answers immediately.